While loading Claude Code activity into a database, Sofia hits a duplicate key error: one developer shows up twice for the same day. She considers keeping only the first row.

That would discard real usage. The Claude Code Usage Report, the beta Claude API endpoint `GET /v1/organizations/usage_report/claude_code`, reports remote and local usage as separate rows. Each record carries a boolean, `is_remote`, that says whether the usage came from remote Claude Code sessions, such as Claude Code on the web. A local row reads:

```json
"is_remote": false
```

Sofia compares the two rows and finds `true` on one and `false` on the other, because the developer used Claude Code both on the web and locally that day. She stores `is_remote` as a column, adds the rows together for a per-person total, and charts them separately to compare remote work with local work.